**In Ruby, where do the model, system prompt and tools go for Claude Managed Agents? And if one run needs different settings, do I have to change the agent for everybody?**

They go on the agent object. You set `model`, `system_` and `tools` when calling `client.beta.agents.create` in the Anthropic Ruby SDK. Note the trailing underscore in `system_`, which keeps the name from shadowing Ruby's `Kernel#system`.

A single run with different settings doesn't require editing the shared agent. The `agent` parameter of `client.beta.sessions.create` has a form called `agent_with_overrides`, and it lets a session override those values for that session only. The agent must still exist beforehand. For a lasting change, use `client.beta.agents.update` instead, where an update that changes the agent creates a new version.